**Worked Example: An Admin's Requests to the LeanData MCP**

This example follows an admin using the LeanData MCP, the Claude marketplace plugin for LeanData Orchestration and Scheduling. The quoted requests are example prompts from the plugin's listing, and each is matched to a listed admin capability.

*Covering an absence.* A rep will be away on paid time off, so the admin writes: "Take Jordan out of rotation while she's on PTO next week." This belongs to managing who gets work. The same category includes giving a rep their turn back, adding or removing pool members, and changing a rep's share, count or place.

*Clearing a rep's memberships.* The admin next writes: "Remove Sam from every round robin pool he's in." Removing pool members is the capability involved, here phrased as one sentence covering several pools.

*Answering a routing question.* Someone wants to know how a lead was assigned, and the admin asks: "Why did the jane.doe@acme.com lead go to Alex?" This draws on the audit capabilities, which exist to find out what happened to a record. Admins can get an explanation of how the record was routed, trace its history, and confirm that a notification or meeting happened.

All three requests are written in ordinary language. According to the listing, Claude handles the reasoning behind such requests, while the organization's rules and permissions are enforced by LeanData throughout.